**Q: I set `ROOMS_API_KEY` in my terminal, then launched my MCP server through the MCP Inspector, and the server acts like the key isn't there. Child processes inherit that, right?**

Not in this case. The MCP Inspector doesn't pass a variable you set in your terminal on to the MCP server it starts. Supply the value with `-e` at the end of the `npx` command instead:

```bash
npx @modelcontextprotocol/inspector python path/to/server.py -e ROOMS_API_KEY=YOUR_KEY
```

Replace `YOUR_KEY` with your actual key. The same rule covers every other environment variable your server reads, not just API keys. If the server gets the URL of a test API from a variable, pass that one with `-e` too.